Kwame develops on a Windows PC, but his repository, build tools, and git all live inside a WSL 2 distribution, the Linux system he runs within Windows. He wants Claude Code to use those Linux tools and paths rather than working from the Windows side.

On Windows, the Claude desktop app's **Code** tab has a **WSL** environment for this case. Kwame clicks the environment selector, the first control in the row under the prompt box, and chooses **WSL**. The session then runs inside the WSL 2 distribution: Claude Code, its tools, and git execute on the Linux side with native paths. The option is for Windows, and the Code tab requires a Pro, Max, Ultra, Team, or Enterprise subscription.